**Bedrock's Mantle endpoint, with or without a signing gateway (commerce-agents)**

When a gateway signs requests on their way to AWS Bedrock's Mantle endpoint, a commerce-agents deployment on the Agent SDK path sets `CLAUDE_CODE_SKIP_MANTLE_AUTH` to `1`. That variable is optional, as is `ANTHROPIC_BEDROCK_MANTLE_BASE_URL`. Anthropic's deployment guide lists the AWS standard chain for credentials on this target and expects model ids that begin with `anthropic.`. The required switch for reaching Mantle is `CLAUDE_CODE_USE_MANTLE=1`.

```python
from merchant_agent_sdk import make_options

options, toolset = make_options()
options.env.update({
    "CLAUDE_CODE_USE_MANTLE": "1",
    "CLAUDE_CODE_SKIP_MANTLE_AUTH": "1",  # a gateway signs the requests
})
```